**Enabling a beta without writing the header**

Developers using a Claude SDK don't need to set the `anthropic-beta` header themselves to try an experimental Claude API feature. They hand the beta name to the SDK, which produces the header automatically. In Rust the name goes to `.add_beta()`, in Java to `.addBeta()`, and in Go or C# to `Betas`. Other SDK languages, Python among them, call the parameter `betas`.